**Meeting an unknown elicitation answer type**

Client code for beta Managed Agents on Amazon Bedrock may one day read an answer to an MCP elicitation (a server's request that a person sign in, consent or otherwise act) whose type is none of `accept`, `decline` or `cancel`. The set is open to additions. The right handling is to count the elicitation as answered even though the value is unfamiliar. This applies to the `response` field of the `user.mcp_elicitation_response` event.